**To list a session's events with `ant`, is it `sessions events list`, `events list`, or something else?**

It is `ant beta:sessions:events list`. The Anthropic CLI builds each command from a resource, an optional subresource joined to it by a colon, then an action and flags:

```
ant <resource>[:<subresource>] <action> [flags]
```

Applied to your case:

```sh
ant beta:sessions:events list --session-id session_01...
```

`sessions` is the resource, and it carries the `beta:` prefix because it is a beta resource. `events` is its subresource, attached with a colon and no space. `list` is the action, and `--session-id` is a flag. A command with no subresource drops that part, as in `ant models list`.